**Listing batches with a gcloud access token**

A gcloud access token, a project and a workspace ID are the inputs for listing Message Batches through Google Cloud. The token is generated inline for the `Authorization` header. The project (`ANTHROPIC_GOOGLE_CLOUD_PROJECT`) and workspace (`ANTHROPIC_GOOGLE_CLOUD_WORKSPACE_ID`) go into the URL path instead of headers:

```bash
curl https://claude.googleapis.com/v1/projects/$ANTHROPIC_GOOGLE_CLOUD_PROJECT/locations/global/workspaces/$ANTHROPIC_GOOGLE_CLOUD_WORKSPACE_ID/invoke/v1/messages/batches \
    -H 'anthropic-version: 2026-10-21' \
    -H "Authorization: Bearer $(gcloud auth application-default print-access-token)"
```

This command is how the Claude API's List Message Batches endpoint is invoked on Google Cloud (Anthropic managed).